Priya, a backend developer, connects Claude Code to an internal API whose short-lived tokens come from a small script. The server's configuration calls the script by a relative path. When it wasn't found, she had Claude run `cd` into the scripts folder in Bash and reconnected, and nothing changed.

Her script is a `headersHelper`, the command Claude Code runs at connection time to generate HTTP headers for an MCP server. Claude Code chooses that command's working directory from the configuration that declares the server, and a relative path resolves against that directory. A `cd` that Claude runs in Bash leaves it where it is. The `/cd` command moves it only for servers that run from the session's primary working directory.

Priya can avoid the question by putting the script on `PATH` or giving an absolute path:

```json
"headersHelper": "/opt/bin/get-mcp-auth-headers.sh"
```